**Making an MCP tunnel from the command line**

A new MCP (Model Context Protocol) tunnel takes one curl request to the Claude API: a JSON body with the tunnel's name, an API key passed as a bearer token, a version header and the mandatory beta header.

```bash
curl https://api.anthropic.com/v1/tunnels \
    -H 'Content-Type: application/json' \
    -H 'anthropic-version: 2026-10-21' \
    -H 'anthropic-beta: mcp-tunnels-2026-06-22' \
    -H "Authorization: Bearer $ANTHROPIC_API_KEY" \
    -d '{"display_name": "Internal MCP servers"}'
```

Status 200 signals success, and the response body is the tunnel object. The request hits Create Tunnel, an endpoint of the research-preview Tunnels API, which can change with no deprecation period.